**Stopping a script from eating the machine**

Imagine Claude requests a data-processing script through the bash tool (`bash_20250124`) on the Claude API, and the script keeps allocating memory or writing files. The application runs the command in its own shell process, so the application is also the place to set a ceiling. On top of isolating the session, cap how much CPU, memory and disk that process can use. Such ceilings are resource limits, and `ulimit` is one way of setting them.